**Before I ask our infrastructure team for anything: what cluster and nodes do I need to run self-hosted Claude Managed Agents sandboxes as plain containers?**

Plain containers means `runc`, the standard container runtime, and two infrastructure conditions apply. First, the cluster must be outside Google Kubernetes Engine (GKE). It still has to meet the self-hosted requirements for other clusters, with the sandboxed runtime (gVisor or Kata) as the one exception. Second, you need nodes used for sandboxes alone, with no other workloads running on them. Keep in mind that under `runc`, agents' commands share the node's kernel, so a kernel flaw can hand an agent the node and every pod on it. Anthropic recommends gVisor or Kata where nodes can run one.